`ANTHROPIC_ENVIRONMENT_KEY` is used by self-hosted sandboxes in Claude Managed Agents. Such a sandbox is declared through its config type:

```
config: {type: self_hosted}
```

Choosing this option divides up security. Hardening, egress, key custody and trust boundaries are owned by the customer. Anthropic, for its part, has things that it cannot do for a sandbox that the customer hosts.